**My personal `allowRead` sandbox paths get ignored when I use Claude Code through Claude Desktop at work. Could a Desktop policy be doing that?**

It could. When an organization sets Claude Desktop's `allowedWorkspaceFolders` policy, Desktop switches on `sandbox.filesystem.allowManagedReadPathsOnly` in the settings it hands to Claude Code. With that key on, Claude Code honors only the `sandbox.filesystem.allowRead` entries from managed settings, so paths you re-opened for sandboxed reads in your user, project or local files don't apply. Your `denyRead` entries keep working, since Claude Code merges those from all loaded scopes. You can't switch the key off in your own files, because it belongs to managed settings only.